**Before I add the Zoho CRM connector, let me check something. Claude gets the same access my own Zoho account has and nothing extra, correct?**

Correct, according to the connector's listing in the Claude marketplace. You sign in with OAuth, and every action then follows your Zoho CRM role and permissions. The listing states the result this way: "Claude can only do what your account allows." So although the connector supports deleting records, creating custom fields, and editing workflow rules, Claude can carry those out only where your account is permitted to. If your role does not allow deleting a record, Claude cannot delete it through the connector on your behalf.